**How do I get token-by-token output from `query()` in TypeScript? I only see whole messages.**

Set the `includePartialMessages` option to `true`. The TypeScript Agent SDK emits its streaming partial message, `SDKPartialAssistantMessage`, only when that option is on. You can recognize one by `type: "stream_event"`. The streamed data sits in its `event` field, whose type is `BetaRawMessageStreamEvent` from the Anthropic SDK.

```typescript
import { query } from "@anthropic-ai/claude-agent-sdk";

for await (const message of query({
  prompt: "Hello",
  options: { includePartialMessages: true },
})) {
  if (message.type === "stream_event") {
    console.log(message.event);
  }
}
```

Each partial message also carries a `uuid` and a `session_id`. Without the option, the `stream_event` branch above never runs.